`first_message_rewritten` is the preserved-thinking prefix break on the Claude API in which the opening user message changes, so replayed `thinking` blocks no longer verify. Its kind is `blocks_modified` or `blocks_removed`, often with `system` listed in `sections`. It occurs when that message carries context rebuilt from live state, such as environment, instructions or a session date. Moving text out of a running conversation's opening message is the same break. The fix is to announce context once, freeze it, and send later changes as an appended message describing the delta.